**I assumed `type="input"` on Claude Code's token metric covered every token sent to the model, but the number looks far too small. Is it broken?**

It isn't broken; `"input"` is narrower than you assumed. The `type` attribute on Claude Code's OpenTelemetry metric `claude_code.token.usage` takes four values: `"input"`, `"output"`, `"cacheRead"` and `"cacheCreation"`. Tokens read from the prompt cache or written to it are left out of `"input"`. Reads are counted under `"cacheRead"` and writes under `"cacheCreation"`, so include those two series when you want cached tokens in your dashboard.

One limit to know: `"cacheCreation"` counts cache writes with the five-minute lifetime and the one-hour lifetime together, so the `type` attribute doesn't separate the two.